Code that extracts JSON from a Claude tool call can cover the case where the response holds no matching `tool_use` block. Starting the result variable at `None` makes that case detectable after the loop, and an `else` branch reports it:

```python
json_entities = None
for content in response.content:
    if content.type == "tool_use" and content.name == "print_entities":
        json_entities = content.input
        break

if json_entities:
    print("Extracted Entities (JSON):")
    print(json_entities)
else:
    print("No entities found in the response.")
```

The Python examples in the April 2024 Claude Cookbook recipe on JSON extraction follow this pattern; the summarization one prints "No JSON summary found in the response."